**Raw audio callbacks on `IZoomVideoSDKDelegate`**

`IZoomVideoSDKDelegate`, the callback interface of the Zoom Video SDK for Windows, has three callbacks for raw audio. `onMixedAudioRawDataReceived` delivers all participants combined. `onOneWayAudioRawDataReceived` delivers the audio of one user and also passes that user as an argument. `onSharedAudioRawDataReceived` delivers audio from a screen share. Each receives an `AudioRawData*`, which holds the PCM samples.

```cpp
class MyDelegate : public IZoomVideoSDKDelegate {
public:
    void onMixedAudioRawDataReceived(AudioRawData* data) override {
        // All participants mixed together
    }

    void onOneWayAudioRawDataReceived(AudioRawData* data,
                                       IZoomVideoSDKUser* user) override {
        // Audio from specific user
    }

    void onSharedAudioRawDataReceived(AudioRawData* data) override {
        // Audio from shared content
    }

    // ... other callbacks
};
```